An online retailer rewrites product descriptions overnight through the Message Batches API and wants to know how much work may wait in the queue. Its script for reading Claude limits crashes while joining model names on one entry. That entry is the batch group from the Rate Limits API, which the Admin API serves at `/v1/organizations/rate_limits`. An example looks like this:

```json
{
  "id": "rlt_01EyY8kq14eviKJPgepbgBH4",
  "type": "rate_limit",
  "group": { "type": "batch", "id": "rlg_01Wn3pBz6kCg9vHtQ7mLxD5a" },
  "models": null,
  "limits": [{ "type": "enqueued_batch_requests", "value": 500000 }]
}
```

The batch entry has `group.type` equal to `"batch"`, no `display_name`, and `models` set to `null`, since only `model_group` entries carry a label and a model list. The script should test `models` before joining it, find the entry by its group type, and read the `enqueued_batch_requests` limiter. The 500000 shown is an example value.